# How to use the keyboard and prompt changes in Claude Code 2.1.83

Version 2.1.83 of Claude Code, the terminal coding tool, added some key bindings and moved another. These steps cover the common tasks.

**Search the transcript.** Enter transcript mode with `Ctrl+O`, then press `/` to search. Use `n` and `N` to step through the matches.

**Open the external editor.** Press `Ctrl+X Ctrl+E`, the readline-native binding that this release added as an alias. `Ctrl+G` still works.

**Stop all background agents.** Press `Ctrl+X Ctrl+K`. The action was previously on `Ctrl+F`, and it moved so that it would stop shadowing readline's forward-char command.

**Rebind actions.** The `chat:killAgents` and `chat:fastMode` actions became rebindable through `~/.claude/keybindings.json`.

**Redraw the screen.** `Ctrl+L` clears the screen and forces a full redraw, which recovers the display when Cmd+K leaves the interface partially blank.

**Clear what you typed.** Use `Ctrl+U` or press Esc twice to clear the prompt input.

**Point at a pasted image.** Pasting an image inserts an `[Image #N]` chip at the cursor, where N is a number. Because the chip sits where you pasted, you can refer to each image by position in your prompt. Since this release Claude can also reference the on-disk path of a clipboard-pasted image, so that it can perform file operations on it.